Three internal tools at a telecom company pull records from the Compliance API, each with its own key. The platform lead wants the security console to show which tool queried the data and when, and has been asking each team to keep its own log.

The Activity Feed already records much of this, because most calls to the Compliance API emit an activity of type `compliance_api_accessed`. Ingesting these with the other activity types puts the access trail in the company's security information and event management (SIEM) system.

Attribution takes two steps. First, scope the request to `GET /v1/compliance/activities` by passing `activity_types[]=compliance_api_accessed`. Second, in client code, take each activity whose `actor.type` is `api_actor` and read `actor.api_key_id`. That value ties the access to a specific Compliance Access Key or Admin API key.

The trail is not exhaustive: some calls, including successful ones, leave no activity.